`/v1/organizations/cost_report` publishes cost data one UTC day at a time. A day becomes visible only after it has ended in UTC, so the day in progress is absent from results. The newest day that does appear can be incomplete. This endpoint is the cost side of the legacy Usage and Cost API on Claude Platform, which Claude Console organizations call with Admin API credentials.